**Q: My understanding is that `/demand-intake` reads my practice config for background, but things like tone and signer aren't pulled from there. Is that right?**

That's right. The demand-intake skill in the litigation-legal plugin of Anthropic's claude-for-legal repository starts by loading this file:

```
~/.claude/plugins/config/claude-for-legal/litigation-legal/CLAUDE.md
```

From it the skill takes demand-letter practice (insurance-tender timing, the materiality threshold for matter creation and any seed-doc templates), landscape (counterparty type and repeat-adversary patterns), risk calibration for pre-estimating materiality, and house style. Four items are explicitly not practice-level defaults: tone, compliance period, marking and signer. Those are set per matter, in the intake step called "Posture for this matter."